**Q: I copied the files from anthropics/cwc-long-running-agents, and I figure a hook forces the evaluator to run on its own. Is that how it works?**

No hook enforces it; you invoke it. The fresh-context evaluator is a separate subagent, defined in `agents/evaluator.md`, that has no Write/Edit tools and grades the work from a context window that never saw the build. After each feature, you or your wrapper script call it:

```bash
claude --agent evaluator -p "<review prompt>"
```

It returns `PASS` or `NEEDS_WORK` with specific findings, and what your loop does with that verdict is up to you. For the Agent SDK, the README lists the `evaluator_optimizer.ipynb` notebook in the anthropics/claude-cookbooks repo as the equivalent.